A tooling engineer maintains the shared editor setup for her company's front-end team. The team's AI client asks for two things before it can reach Vuetify's documentation server: an address and the transport that the server speaks. She needs both exactly right.

Vuetify MCP, the official Model Context Protocol (MCP) server for the Vuetify ecosystem, is hosted at this endpoint:

```
https://mcp.vuetifyjs.com/mcp
```

The transport is streamable HTTP. She enters that URL in the client and selects streamable HTTP as the way to connect. Claude, Cursor, Grok and other MCP clients can use the server, so the same address serves teammates on different tools. The public documentation tools work with no account, while creating or updating Vuetify Bins, Playground demos and vtfy.link short URLs uses Vuetify One OAuth.